**Can I defer an entire MCP server's tools in one setting, rather than tool by tool? I'm using the MCP connector on the Claude API.**

You can. Set this on the server's toolset in the MCP connector:

```text
default_config: {defer_loading: true}
```

Deferred definitions load only when needed instead of counting as input on every turn. When Anthropic tested this with a public GitHub MCP server on an earlier model, the run cost dropped and accuracy stayed the same.

One thing must accompany the setting: a tool search tool in the request. In the same test, with the toolset deferred and no tool search tool present, not a single run called the server's tools.